**Q: I'm planning a night out and I'm pretty new to adding things to Claude. If Fever Event Discovery turns up a show I like, will it tell me anything useful about it, like when and where it is, or do I just get a name?**

You get more than a name, going by the Claude marketplace listing. It says Fever Event Discovery provides event details including schedules, venues, ratings and pricing. For your night out, the schedule answers when the show is on, the venue answers where it takes place, and the pricing answers what it costs. Ratings are the other detail the listing names, so you can also see how an event has been rated.